A film-archive assistant exposes two functions, one to search and one to fetch a record. Its developer is about to tag both for reuse, and realizes that would leave fewer markers for the instructions, documents and chat.

One tag is enough. Prompt caching in the Claude Messages API allows four breakpoints per request, and a breakpoint on the last tool caches every tool definition. Add `cache_control` beside `name`, `description` and `input_schema` on the final tool only. In Python:

```python
tools = [
    {
        "name": "search_documents",
        "description": "Search the film archive",
        "input_schema": {
            "type": "object",
            "properties": {"query": {"type": "string"}},
            "required": ["query"],
        },
    },
    {
        "name": "get_document",
        "description": "Retrieve an archive record by ID",
        "input_schema": {
            "type": "object",
            "properties": {"doc_id": {"type": "string"}},
            "required": ["doc_id"],
        },
        "cache_control": {"type": "ephemeral"},
    },
]
```

Here `get_document` carries the marker and `search_documents` is cached with it. Changing a tool definition invalidates this segment and every segment after it.